Whether a custom Agent Skill gets scanned in a Claude Enterprise organization depends on where it was uploaded. A Skill sent through the Skills API or added in the Claude Console is left uncovered. One uploaded in Claude Cowork or claude.ai is covered, provided the organization has switched the feature on. The feature that draws this line is called Skill content scanning, and it is offered to Claude Enterprise organizations.